**Work items in a self-hosted environment**

A work item is a unit of work in a Claude API self-hosted environment, represented in the beta API by the `BetaSelfHostedWork` object. Two events put work items in the queue: the creation of a session, and the arrival of new messages in a long-dormant session. The environment worker polls for this work and executes it in a self-hosted sandbox.